**Q: My understanding is that Claude Code Action always makes a fresh branch for its commits, wherever you call it from. Right?**

Not always. The branch that Claude Code Action (`anthropics/claude-code-action`) uses depends on where Claude was invoked:

- **Open pull request:** Claude pushes directly to the existing PR branch.
- **Closed or merged pull request:** Claude creates a new branch, because it cannot push to closed PR branches.
- **Issue:** Claude always creates a new branch, with a timestamp.

A new branch therefore appears in two of the three cases. A request made on a PR that is still open puts the commits on the branch under review, while the same request made after that PR is closed or merged produces a separate branch.